An IT administrator at a furniture retailer switched off one design toggle for the sales team's role, and the team can still create designs inside their conversations. The explanation is that Claude Enterprise custom roles have two separate capabilities for Claude Design, and he changed the other one.

Claude Design [standalone] controls access to standalone Claude Design at claude.ai/design and nothing more. Creating designs with Claude Design in conversations and in the Artifacts tab is governed by a different capability, Design, which is listed under Artifacts. To stop the sales team from creating designs in conversations, he turns off Design on the role's Capabilities tab, and no other role of theirs may grant it. Members without Design can still open designs shared with them, comment on them, and use them.